**People keep telling me to "smoke-test" Claude Managed Agents sessions. What does that actually look like, and is it mandatory for every agent?**

It is one cheap probe turn sent before the real kickoff (the message that starts the task). For an agent that works with an issue tracker, the probe could read:

```text
Confirm you can reach <service> and list 1-2 items; don't start the task
```

Verify the reply, then send the real kickoff.

Not every agent needs it. Run the probe when the job depends on MCP servers, credentials or locked-down hosts, because a wrong credential, or a blocked host that the agent reaches only from the sandbox, shows up only on first use. An agent with no external dependencies can skip the probe.